**Scaling AI Across a Retail Enterprise**

Anthropic's Enterprise AI Transformation Guide for Retail calls its third step "Scale impact." This step deals with the move from successful pilots to transformation across the whole enterprise, and the guide says that the move requires three things. The first is structured training programs that build genuine AI capability. The second is centers of excellence that include domain experts from merchandising, marketing and operations. The third is governance that scales with adoption while maintaining brand consistency and customer privacy.

On training, the guide holds that scaling success depends on developing deep AI capability in every role of a retail organization. It does not prescribe one course for everyone, because different audiences need different learning journeys. Four audiences are named: executive leadership, middle management, frontline teams, and power users and champions.

The guide also urges retailers not to overlook experiential learning. Hackathons are one of its examples. They bring energy to what might otherwise feel like mandatory training, the guide says, because learning happens organically when teams compete to solve real business problems with AI.

A center of excellence, in the guide's terms, is a specialized team dedicated to sustaining and expanding AI capabilities. Such a team has three jobs. It develops best practices for implementation across functions, which keeps approaches consistent and knowledge shared. It gives technical support and troubleshooting when users run into challenges. It also experiments systematically with new use cases.